**I'm on the Max plan and use Claude Code all day. Can I hook up Stripe's Link wallet there so it can buy things for me?**

Not for now. Link, Stripe's digital wallet, is available only in Claude Duet, and it isn't available in Claude Code, Cowork, or Claude. Your Max plan does meet the plan requirement, because Claude Duet is a research preview for Pro and Max plans in the US. Besides the plan and being in the US, you also need a US payment method. If you meet those conditions, you connect Link in Claude Duet, which can then pay for the purchases that you approve.